**The `anthropic-version` header**

`anthropic-version` is a request header accepted by `POST /v1/messages`, the Create a Message endpoint of the Claude Messages API. Its value is a string, and that string states which version of the Claude API the request should use. The header is listed as optional. It is sent with the HTTP headers rather than among body parameters such as `messages` and `max_tokens`.